**A Claude Code plugin for semantic search, RAG and recommendations**

Recommendation systems, semantic search features and RAG applications (RAG stands for retrieval-augmented generation) are three kinds of project named in one Claude plugin marketplace listing as its target uses. Developers working on them are the audience that the listing addresses. The plugin in question is Pinecone, a vector database integration that works inside Claude Code.